**Ultrareview with a PR reference mixed into a sentence**

Ultrareview, the research preview cloud review in Claude Code, doesn't start when the text after `/code-review ultra` blends a pull request reference with other words:

```text
/code-review ultra check PR 123 again
```

Claude Code asks you to run the command again in one of two forms. Passing the PR number alone reviews that pull request. Leaving the reference out reviews your current branch.